At a quiet hour with three users online, a birdwatching log app gets HTTP 529 while asking Claude to turn field notes into structured sightings. The developer checks the app's own traffic and finds nothing unusual.

In the Claude API, 529 `overloaded_error` means the API is temporarily overloaded. It can occur when traffic is high across all users, so a small app can see it too. For requests that use structured outputs, as this one does, a 529 can also mean that the API can't compile the request's JSON output schema right now, and the advice is to retry later.

By default the SDK retries statuses of 500 and above up to two times, unless the `x-should-retry` header is `false`. If those attempts fail, the app keeps the notes and submits them again later.